**Q: Claude Code asked me something about credits in the middle of a Fable 5.1 session. I closed the dialog without reading it, and the turn ended. What happened?**

That dialog was the Fable usage-credits consent prompt, which asks you to confirm that continuing on Fable uses usage credits. If you dismiss it mid-session, or it closes unanswered, Claude Code can end the turn with one of these messages:

```text
Fable limit reached · continuing on Fable 5.1 uses usage credits, and the prompt to confirm went unanswered · nothing was sent · answer it where this session is running, or /model to change
Fable 5.1 now uses usage credits · the prompt to confirm went unanswered · nothing was sent · answer it where this session is running, or /model to change
Claude stopped here because Fable 5.1 now requires usage credits.
```

The error reports a missing answer, whether or not a quota was reached. Send another prompt where the session runs and answer the consent prompt when it reappears.